**Q: Why do I get a 400 when I define the computer use tool in a mid-conversation system message? My custom tools work fine that way.**

That is a restriction of the `inline-tools-2026-09-15` beta on the Claude Messages API. While the beta lasts, neither the computer use tool nor the browser use tool can be defined by value, that is, with a full `tool_definition` inside a `tool_addition` block. The 400 error's message says so.

Declare the tool in the `tools` array instead, then add it by reference: append a `role: "system"` message with a `tool_addition` block whose `tool` is `{"type": "tool_reference", "name": "..."}`, using the name you declared. The header you already send covers additions by reference.